**I prefer adding MCP servers to Claude Code as JSON. Do I put the OAuth client secret inside the JSON next to the client ID?**

Keep the secret out of the JSON. With `claude mcp add-json`, the client ID and the callback port belong in an `oauth` object, as `clientId` and `callbackPort`, while the secret is supplied through `--client-secret` as a separate flag:

```bash
claude mcp add-json my-server \
  '{"type":"http","url":"https://mcp.example.com/mcp","oauth":{"clientId":"your-client-id","callbackPort":8080}}' \
  --client-secret
```

If you registered a redirect URI for your OAuth app, set `callbackPort` to the port in it. Remove the server with `claude mcp remove <name>` first if it already exists. This setup is for HTTP and SSE servers only.